**Two outbound destinations, two separate settings**

Locking down egress for a Helm-deployed MCP tunnel means accounting for two destinations: the upstream MCP servers, and the tunnel edge that cloudflared connects to. The servers are listed as CIDR ranges or pod label selectors in `networkPolicy.egress.mcpServers`, while the edge is allowed through `networkPolicy.egress.cloudflaredEgressCIDRs`. The switch that turns the outbound restriction on is `networkPolicy.egress.enabled: true`. Inbound traffic needs no extra work, since Anthropic's chart ships with `networkPolicy.ingress.enabled: true` and so denies ingress to the proxy pod. MCP tunnels on Claude Platform are a research preview feature.